**What changes and what stays in your records after a relink**

Two stored items get replaced and two inputs stay fixed. You overwrite the `connection_id` and the OAuth tokens with what the new approval produces. The user profile and the scope, `offline_access` included, are reused as they were. Ahead of the approval, end the current connection if the profile still reads **Linked**. That is the relink procedure for a Linked billing customer with a refresh token in the Claude Platform OAuth beta, and it finishes with the profile back at **Linked**.